Setting up Claude Platform on AWS or Claude Models on Google Cloud (Anthropic managed) in a cloud account that was already linked to your Anthropic organization gives that account a new Claude Platform organization. Connecting the new organization to yours takes another verification of the account, and the connection isn't one you can reverse on your own. Repeat the pre-linking check for reasons to wait, then use the operation that does both jobs: refreshing the linked account.